**Q: I'm generating MCP connector requests for Claude from config files. What should my code check about how `mcp_servers` and `tools` line up?**

Check the link in both directions, because the Messages API enforces both for the MCP connector (beta). First, each MCPToolset, meaning a `tools` entry of type `mcp_toolset`, must have an `mcp_server_name` that matches a server defined in `mcp_servers`. Second, each server in `mcp_servers` must be referenced by exactly one MCPToolset, which rules out both zero and two.

```json
{
  "mcp_servers": [
    {
      "type": "url",
      "url": "https://example-server.modelcontextprotocol.io/sse",
      "name": "example-mcp"
    }
  ],
  "tools": [
    { "type": "mcp_toolset", "mcp_server_name": "example-mcp" }
  ]
}
```

If tools on one server need different settings, express that in the `configs` object of its single toolset.